Gardeners send plant-problem descriptions to an advice app backed by the Claude API. To save money, the developer compared models at their default settings, kept a mid-tier one, and then turned its effort down notch by notch. He believes the search is finished.

His procedure has a blind spot. The cheapest configuration is frequently a stronger Claude model at lower effort, and a search that fixes the model at default effort and then tunes effort never tests that pairing. A stronger model tends to spend fewer tokens on the same task, so it can win on cost as well as on score.

The token saving is a measured direction rather than a fixed magnitude, so he cannot plug in a percentage. He should lay tiers and effort levels out as one grid, start from the top tier's low-effort cell, and measure score and cost on his own eval.